To see what is currently attached to a Claude Managed Agents session, a Go program asks for the session's resources and reads the `ID` and `Type` of each one. A resource is something attached to the session, for example an uploaded file. The entries arrive in `listed.Data`, ready for a `range` loop. The Anthropic Go SDK provides this through the beta method `Sessions.Resources.List`, called with the session ID:

```go
listed, err := client.Beta.Sessions.Resources.List(ctx, session.ID, anthropic.BetaSessionResourceListParams{})
if err != nil {
    panic(err)
}
for _, r := range listed.Data {
    fmt.Printf("%s (%s)\n", r.ID, r.Type)
}
```